An organization may want its mandatory launcher to receive options, such as a profile name, whenever Claude Code starts one of its own processes through it. Those options go directly after the launcher's absolute path, as in `/opt/corp/launcher --profile cc`, and the script strips them off again ahead of `exec`. Claude Code parses the string as an argument list and not as a shell command. It belongs in the `CLAUDE_CODE_PROCESS_WRAPPER` environment variable (v2.1.208 or later, ignored on Windows) or in the `processWrapper` setting (v2.1.210 or later), which share one format.